**Helper script not running in Claude Code. How do I find out why?**

Run `/status` in Claude Code on the affected computer. For organizations that manage Claude Code in the terminal from the Enterprise Admin Console, the command shows why the **Helper script** (from the **Connection** page) or the **OTLP headers helper script** (from the **Telemetry & updates** page) didn't run.

Claude Code checks both scripts before running them. On macOS and Linux a script is refused if the developer's account can change it, its interpreter, a file named by an argument, or a folder above those, or if Claude Code runs as root. On Windows it must be under `C:\Program Files`.